**Q: I'm new to this, so forgive the basic question. When Anthropic's lesson differentiation skill makes math worksheets, what fill-in-the-blank sentences do students get to help them explain their thinking?**

Those are called sentence supports, or sentence frames. The math worksheet outline of the `k12-lesson-differentiation` skill (GitHub repository anthropics/k12-teacher-skills) lists two of them in the Vocabulary section, under the line "You can use these sentence supports:"

- "I know ____ and ____. The part I don't know is ____."
- "My strategy was ______ because ______."

The first has a student state what is known and what is missing. The second has a student name a strategy and give a reason for it. The skill requires sentence frames on all three worksheets, for the below, at and above grade-level tiers, and keeps them identical across the three.